**`always_allow` is the toolset's default policy**

When a Terraform configuration sets no default permission policy for the Managed Agents toolset `agent_toolset_20260401`, the policy that applies by default is `always_allow`. A permission policy decides between auto-approving tool calls and requiring confirmation for them. To change that default for the toolset's tools, the Anthropic Terraform provider's `anthropic_beta_agent` resource offers the attribute `tools.agent_toolset_20260401.default_config.permission_policy`.

```terraform
default_config = {
  permission_policy = { always_allow = {} }
}
```